For structured tasks from a Zoom meeting transcript, the Zoom plugin's AI Integration guide (anthropics/knowledge-work-plugins) prompts OpenAI's `gpt-4` for a JSON array of `{task, owner, deadline}`:

```javascript
async function extractActionItems(transcript) {
  const response = await openai.chat.completions.create({
    model: 'gpt-4',
    messages: [{
      role: 'system',
      content: 'Extract action items as JSON array: [{task, owner, deadline}]'
    }, {
      role: 'user',
      content: transcript
    }],
    response_format: { type: 'json_object' }
  });
  
  return JSON.parse(response.choices[0].message.content);
}
```

An overall summary is a different job. Once the meeting is over, the full transcript goes to `gpt-4` with a request covering key discussion points, decisions made, action items with owners and follow-up needed, in `generateMeetingSummary`.